The Claude Enterprise IP allowlist (beta) doesn't stop a blocked user's cloud scheduled tasks. They keep starting runs on schedule or on GitHub events, with no time limit. This applies to scheduled tasks in Cowork and in the unified Claude experience, and to Claude Code cloud scheduled tasks. From outside the allowed IP ranges, the user can't open or change these tasks in the Claude apps.